A parking-garage operator's Go backend will have Claude answer drivers' billing questions. The developer was about to write her own request-signing code around an HTTP client so that calls would carry the company's AWS credentials.

The Go SDK already includes a client for Claude Platform on AWS, the Anthropic-operated service whose requests are SigV4-signed (signed with AWS credentials). It sits in the SDK's `aws` subpackage, so one install covers it:

```bash
go get github.com/anthropics/anthropic-sdk-go/v2
```

Import the subpackage under the name `anthropicaws`:

```go
import anthropicaws "github.com/anthropics/anthropic-sdk-go/v2/aws"
```

Then build the client, passing a context and a config:

```go
anthropicaws.NewClient(ctx, anthropicaws.ClientConfig{})
```

Because the `ClientConfig{}` here is empty, the region and workspace ID must come from `AWS_REGION` and `ANTHROPIC_AWS_WORKSPACE_ID`, and neither has a default. The resulting client is used like the first-party one, with bare model IDs such as `claude-opus-5-6`.